Managing a user profile on Claude Platform covers three jobs: checking whether Anthropic has restricted or banned it, updating it when the end customer's details change, and deleting it. A user profile is the record you create for each end customer. All three jobs have the same two prerequisites. The first is the profile's ID, which starts with `uprof_` and which you stored at creation time. The second is a set of credentials for the organization that created the profile; use the ones you created it with.